**Finding the TXT value for an Azure Key Vault key**

When the key for MCP Registry DNS authentication lives in Azure Key Vault, a login attempt is what reveals the record to publish. The output includes an "Expected proof record", a line carrying the public key:

```text
${MY_DOMAIN}. IN TXT "v=MCPv1; k=ecdsap384; p=${PUBLIC_KEY}"
```

Copy it into your DNS provider's control panel on the domain apex (a selector such as `_mcp-auth.example.com` will not be seen). Once it has propagated, an identical invocation completes the login to the Registry, which is still in preview. The command for both steps is `mcp-publisher login dns azure-key-vault`:

```bash
mcp-publisher login dns azure-key-vault --domain="${MY_DOMAIN}" --vault "${MY_KEY_VAULT}" --key "${MY_KEY_NAME}"
```